Claude Models on Google Cloud (Anthropic managed) is reachable from the Anthropic CLI (`ant`) once it has a project and a workspace ID.

```sh
export ANTHROPIC_GOOGLE_CLOUD_PROJECT="<project>"
export ANTHROPIC_GOOGLE_CLOUD_WORKSPACE_ID="<workspace id>"
```

Passing `--google-cloud-project` and `--google-cloud-workspace-id` is the flag-based way to supply the same values. Two cautions apply: `ant auth login` is not used for this platform, and other credentials can outrank these settings.